**`background_tasks` and `session_crons` in Claude Code hook input**

`background_tasks` and `session_crons` are fields in the input that Claude Code passes to Stop and SubagentStop hooks. Version 2.1.145, dated May 19, 2026, introduced them for those two hook events. The same release extended a second kind of input: the JSON handed to the status line began to include GitHub repo and pull request (PR) information when Claude Code detected it.